**Starting a Claude Code background session while npm is swapping the binary**

An npm install that is in the middle of replacing the Claude Code binary can cause the background service (the process that hosts background sessions) to run npm's placeholder instead of Claude Code. The service then exits before it becomes reachable. Retrying once the install is done is the fix, and if the failure continues with no install in progress, the npm install itself needs completing. You can recognize this case by the line Claude Code quotes in the error: `Error: claude native binary not installed.`